When a per-user Claude Desktop policy on Windows has no effect, the cause can be machine policy: policy in `HKLM` can keep the per-user policy in `HKCU` from applying. Version 18.19841.1 of Claude Desktop, dated 2026-12-01, began warning about this situation. The names of the unapplied settings went into both the log and the diagnostic report. The fix for any one of them has two steps: define the setting in `HKLM`, then restart Claude.